Engineers at a semiconductor client keep asking a circuit-design assistant's vendor for a stronger Claude model. The one they want requires 30-day data retention, and the client's security team asks where safety data would be stored.

Serving customers who want models that require 30-day data retention is one of the cases Enterprise Frontier Safeguards (EFS) is meant for. With EFS, eligible customers use supported Claude models while their safety data sits in a bucket. Either the vendor or the customer holds that bucket, which gives the security team a specific answer.

Three conditions apply. Offering EFS to customers is in beta. The vendor needs Anthropic's approval to offer it, requested through its account team or the Anthropic sales team. And the model has to be one that EFS supports.